**Checking an artifact version's metadata from a shell**

Someone who holds a compliance API key and an artifact version ID can see that version's metadata with one shell command. With the key stored in `ANTHROPIC_COMPLIANCE_API_KEY` and the ID stored in `ARTIFACT_VERSION_ID`, this curl request authenticates with a Bearer token:

```bash
curl https://api.anthropic.com/v1/compliance/apps/artifacts/$ARTIFACT_VERSION_ID \
    -H 'anthropic-version: 2026-10-21' \
    -H "Authorization: Bearer $ANTHROPIC_COMPLIANCE_API_KEY"
```

The command reaches the Claude API's Get artifact metadata endpoint.